Triple-digit gains in speed-to-market are what Anthropic's case study reports for the marketing teams of one global trading business. Those teams rely on Claude for writing content and translating it across languages, and Olga Pirog credited these two capabilities with letting the company scale globally. The business is IG Group, whose global content production pipeline the case study says was accelerated as a result.